Kwame, a backend engineer, has been asked to package his company's API security rules so the coding agent applies them. He needs to know what the package looks like and where it should go.

According to Anthropic's AI-native SDLC playbook, this package is a skill: a folder holding a file named SKILL.md. The frontmatter at the top states when the skill triggers, and the body states what Claude should do. The playbook's example begins:

```
---
name: secure-api-review
description: Apply the API security standard. Use whenever creating or
  modifying an external-facing endpoint, reviewing API code, or
  generating an OpenAPI spec.
---
# Secure API review
```

Kwame has two ways to distribute it. Placing the folder in the repo at `.claude/skills/<name>/` means it ships alongside the code. Alternatively, it can reach the whole organization through a plugin.